A Claude API response may show a sandbox command with no result attached. This happens when Claude has also called a client tool, one whose output the developer supplies. The next step is to send back `tool_result` blocks for the client tools, after which a later response carries the missing output. This is the exception to the code execution tool's usual pattern of running commands server-side and returning results in the same request.